A correspondence manager at an insurer already has a house layout for approval letters to providers, though none for other outcomes. She wants generated letters to follow her layout where one exists and wonders what the others will look like.

The Decision & Notification subskill of the Prior Authorization Review Skill, a Claude Code skill in Anthropic's anthropics/healthcare repository, addresses both cases. Before generating letters, Claude is told to check whether custom templates exist in the `prior-auth-review-skill/assets/` folder. If a template file is found for the decision type, Claude is to read it and use it as the base template.

If no template is found, Claude is to generate a nicely formatted PDF using the placeholders defined in `notification-letter-templates.md`, which also holds template instructions. Her approval template therefore belongs in that assets folder, and decision types without a template fall back to the placeholders.